The "menu" approach to Claude skill design has a skill's SKILL.md file describe what is available and reference separate files by relative path. Anthropic's guide "How to create Skills" (November 19, 2025) clarifies that those files don't need to represent mutually exclusive paths. The key principle, in the guide's words, is "breaking content into reasonable chunks and letting Claude select what's needed based on the task at hand."